# Worked example: a phishing campaign hits two Claude Enterprise administrators

Omar, an `owner`, and Priya, the `primary_owner`, both entered their details on a fake login page. The security team holds an Enterprise Admin API key with `write:members` and uses the beta sign-out endpoint, `POST /v1/organizations/users/{user_id}/sign_out`.

**Omar.** The request returns 200. His role is no obstacle, because the key can sign out owners, `membership_admin` members, and members whose custom roles allow managing owners. Omar is also primary owner of a different organization, which makes no difference: only his role in the calling organization counts. He loses his sessions, trusted devices, and push-notification registrations there too, and on his individual plan, since those belong to his account. The OAuth tokens are the one part limited to the calling organization. Another owner could have done the same with **Sign out everywhere** on the Members page.

**Priya.** The request returns 400 in the standard Claude API error shape, with the specific code in `error.details.error_code`:

```json
{
  "type": "error",
  "error": {
    "type": "invalid_request_error",
    "message": "...",
    "details": {
      "error_code": "cannot_sign_out_primary_owner"
    }
  },
  "request_id": "req_018EeWyXxfu5pfWkrYcMdjWG"
}
```

Nobody in the organization can sign out its primary owner, and the Members page is no way around that. The team calls Priya, who signs out her own sessions from her account settings in claude.ai.

**The second pass.** The audit log export shows a sign-in for Omar two minutes after the request. A sign-in already under way can finish during the request or up to 5 minutes after it, so the team resends. Omar says he was also signing in to Claude Code. App sign-ins aren't recorded in the audit log export or the Activity Feed, so the team sends the request once more after 5 minutes.